**Default model in Claude Tag admin settings**

Claude Tag admin settings hold the same default model that users can request for a Slack channel, meaning the model new threads start on. An Owner can set it at three scopes: the whole organization, one workspace, or one channel. A Claude Tag admin can set it for a workspace or a channel. Claude Tag is available on Team and Enterprise plans.